Every morning Dmitri pastes the same paragraph into Claude Code: how his accounting app names its database tables, why the team keeps tax calculations in a single module, and which style rules apply. On the days he forgets, he has to explain it all halfway through a task.

That paragraph belongs in CLAUDE.md, the project file that Claude Code reads automatically in future conversations. The `/init` command creates the file from a scan of the codebase. Coding standards, project-specific notes and architectural decisions documented there influence all future interactions, with no pasting needed. Dmitri writes the naming rule, the tax-module decision and the style rules into CLAUDE.md once. As he records more about the app's patterns and requirements, Claude becomes increasingly effective on the project.